**Q: We have skill scanning on in Claude Desktop. Does it affect memory? And is a skill unavailable while its update is being checked?**

Memory is affected, and the skill stays available. From Claude Desktop v20.12914.0 (2026-12-31), with the managed setting `skillScanningEnabled` set to `true`, Claude in the Claude tab didn't save a memory if the security check of its text couldn't be completed. That is one possible reason for a memory that wasn't saved.

For skills, the previous version stays in use while the new one is scanned, so users keep working with the earlier version during the check.